**How to route the Anthropic Python SDK through a proxy and a custom endpoint**

The Anthropic Python SDK (the `anthropic` package for the Claude API) lets you change where requests go and how they travel. Two settings on the `Anthropic` client control this: `base_url` names the API endpoint, and `http_client` supplies the HTTP layer.

1. Import `DefaultHttpxClient` alongside `Anthropic`. For an async client, the counterpart is `DefaultAsyncHttpxClient`.
2. Build the HTTP client with a `proxy` argument and pass it as `http_client`.
3. Set `base_url` in code, or leave it out and set the `ANTHROPIC_BASE_URL` environment variable.

```python
from anthropic import Anthropic, DefaultHttpxClient

client = Anthropic(
    base_url="http://my.test.server.example.com:8083",  # or ANTHROPIC_BASE_URL env var
    http_client=DefaultHttpxClient(proxy="http://my.test.proxy.example.com"),
)
```

The SDK's own client classes are the right choice because they keep its default timeouts and connection limits. A raw `httpx2.Client` should not be passed for that reason, and a client from the `httpx` package should never be passed.

4. Send a simple request to try the setup:

```python
response = client.messages.create(
    model="claude-opus-5-6",
    max_tokens=16000,
    messages=[
        {"role": "user", "content": "What is the capital of France?"}
    ]
)
```

5. To see SDK logs while testing, run the program with the environment variable `ANTHROPIC_LOG` set to `debug` or `info`. The SDK emits those logs through the `logging` module in Python's standard library.